A `message_delta` event carries two things that code processing raw Claude API stream events often needs: `stop_reason`, which says why the response stopped, and usage, the token counts. These are message-level updates, meaning that they describe the message as a whole and not one block of content. Tracking token usage is a best practice for streaming, and `message_delta` is the event that contains that information.